A real estate listing tool shows a spinner while agents draft descriptions and compare nearby prices. The developer computes "busy" by checking each agent's thread, and sometimes the spinner disappears although a workflow run in the session is still going.

The session's own `status` field in Claude Managed Agents (beta) is the better signal, because it aggregates all agent activity (it is `Status` in C# and Go). If at least one thread is `running`, the session is `running`. A workflow run that's running can also keep the session `running`, even while none of that run's threads is working, which is the case the home-made check missed.

When no thread is working and a thread waits on your client, the session is `idle`. The listing tool should therefore check whether a thread needs something from it before telling the user that the draft is finished.